**Putting Claude Code inside your own application**

If you are building a product in Python or TypeScript and the work Claude does is part of that product, you want Claude Code as something your application can call. A library exists for exactly that case, and it exposes the engine behind the Claude Code CLI to your code. It sits at the far end of Claude Code's automation options, past cloud scheduled tasks and headless mode, and it is called the Agent SDK.